A warehouse developer named Sam has a tool that answers a yes-or-no question: is an item in stock? Another returns a single count. Sam has been wrapping these answers in objects like `{"value": true}`, assuming machine-readable results must always be objects.

The Model Context Protocol (MCP) specification 2026-07-28 does not require that. The `structuredContent` field of a tool result, which carries structured data, can be any JSON value: an object, array, string, number, boolean or null. The one condition is that if the tool defines an `outputSchema` (a JSON Schema describing its output), the value conforms to it. Sam's stock check can therefore return `"structuredContent": true`, and the counter can return `"structuredContent": 42`, provided any `outputSchema` declared for those tools describes a boolean and a number respectively.